"Joint confirm" is the name of the closing run, Step 5, in an eval-driven search for a cheaper way to run a Claude-powered app. It is pre-registered, meaning its pass criteria are recorded before it starts, and it evaluates the model, the prompt and the effort setting as a single configuration. Its score is the result that gets reported. The per-round scores that selected each piece are not the headline, because three sequential selections, each made on the data that chose it, overstate the combined win.